The bottom of a real-estate agent's new video shows captions that she did not request, and they misquote her script and appear at the wrong moments. The QuickDesign skill (quickdesign plugin, anthropics/claude-plugins-community) lists this as a failure mode of Seedance 2.0 Reference-to-Video. When a prompt includes quoted speech, the model burns captions into the pixels, and those captions hallucinate, with partial sentences, paraphrased words and wrong timing. The skill says to always include this line in the prompt:

```
No subtitles or on-screen text.
```

The agent does want captions, only accurate ones. For that case the skill points to a step after generation, the QuickDesign CLI command `quickdesign video subtitle`, whose dedicated endpoint runs real ASR (automatic speech recognition). She suppresses the model's own captions in the prompt and adds captions afterwards with that command.